**Building with the Claude API (Claude Academy course)**

"Building with the Claude API" is a course on Claude Academy, at academy.claude.com. It is divided into ten parts, listed in this order: Accessing Claude with the API, Prompt evaluation, Prompt engineering techniques, Tool use with Claude, RAG and Agentic Search, Features of Claude, Model Context Protocol, Anthropic apps - Claude Code and computer use, Agents and workflows, and Final assessment. RAG stands for Retrieval Augmented Generation. The course therefore opens with basic API access, and its last teaching module is about agents and workflows.